**Can every Claude Enterprise organization turn on in-app surveys, or do certain security and compliance setups rule them out?**

Not every organization can. In-app surveys, the short cards that ask team members how Claude is helping them, are generally available for Claude Enterprise, but they aren't currently available with a HIPAA configuration.

Customer-managed encryption keys are a different case. Surveys can now be enabled for organizations that use them, so that setup doesn't prevent an organization from running a survey. Keep the two apart when checking eligibility: customer-managed encryption keys are supported, while a HIPAA configuration currently is not.